**Why /skill-doctor matters in Claude Code**

Claude Code's `/skill-doctor` command shows users which skills to remove. The reason it is useful lies in how loading works: each skill that loads occupies room in the conversation, whether or not it ends up being used. By listing the unused skills and the context cost of each one, `/skill-doctor` replaces guessing about which skills to cut with a concrete list.